Before widening a Claude Code pilot from ten developers to the whole department, Victor, an engineering manager, is comparing coding tools feature by feature. One row in his spreadsheet asks whether the tool can filter out output that matches publicly available code or show where such code came from.

For Claude Code, that row gets a no. Public code filtering and attribution capabilities are not currently on the Claude Code roadmap. Anthropic is aware that this is a blocker for scaling Claude Code to more users and is looking into solutions.

Some customers use BlackDuck for code scanning in the meantime. If Victor evaluates it, he should know that feedback on its cost and on its false positives has been mixed.